**SCIM groups in Claude Enterprise**

SCIM groups are identity provider groups that sync to Claude automatically when an Enterprise organization uses SCIM directory sync. They carry a sync indicator in the groups list. Custom role assignments and spend limits work on them the same way as on manually created groups. The differences are that they can't be renamed or deleted in Claude and their members are managed in the identity provider. The "SCIM Sync" button next to "Add group" refreshes them manually.